One change goes in, it is measured on the project's own workload, and it is kept or reverted before the next one is tried. That validation loop produces the real results of Claude API cost optimization. Any number calculated earlier, from the spend profile and Anthropic's published figures, has not passed through the loop. Those earlier numbers are called expected savings, and a report should present them as planning numbers, never as savings already achieved.